**Q: If I run the ip-legal cease-desist command with no flag, it asks which side I'm on rather than guessing. Correct?**

Correct. In Anthropic's claude-for-legal repository, the ip-legal plugin's cease-desist skill accepts `<--send | --receive> [context, counterparty, or path to incoming letter]`. When neither flag appears, the skill tells Claude to ask one time: "Are we sending a cease-and-desist (you're asserting) or triaging one we received (you're defending)?" Claude then dispatches to the matching mode. Passing a flag up front avoids the question, as the first two of these invocations do:

```
/ip-legal:cease-desist --send
/ip-legal:cease-desist --receive ~/Downloads/incoming-cd-acme.pdf
/ip-legal:cease-desist
```